Validation should precede execution when Claude sends tool arguments, and in Python it can happen by constructing Pydantic models from the input dictionary. Required keys are read directly, while `.get` supplies 3 for a missing priority and False for a missing `is_public`. The author model goes to the tool through `model_dump()`. The Claude Cookbook's April 12, 2024 Pydantic recipe puts this in `process_tool_call`.

```python
from pydantic import BaseModel, EmailStr, Field

class Author(BaseModel):
    name: str
    email: EmailStr

class Note(BaseModel):
    note: str
    author: Author
    tags: list[str] | None = None
    priority: int = Field(ge=1, le=5, default=3)
    is_public: bool = False

class SaveNoteResponse(BaseModel):
    success: bool
    message: str

def save_note(note: str, author: dict, priority: int = 3, is_public: bool = False) -> None:
    print("Note saved successfully!")

def process_tool_call(tool_name, tool_input):
    if tool_name == "save_note":
        note = Note(
            note=tool_input["note"],
            author=Author(name=tool_input["author"]["name"], email=tool_input["author"]["email"]),
            priority=tool_input.get("priority", 3),
            is_public=tool_input.get("is_public", False),
        )
        save_note(note.note, note.author.model_dump(), note.priority, note.is_public)
        return SaveNoteResponse(success=True, message="Note saved successfully!")
```